Kai is a cybersecurity company whose AI-native platform for autonomous defense uses Claude as its analysis layer. Once the platform has validated a security finding as a true exposure, it generates what Anthropic's case study on Kai calls least-invasive auto-remediation. Part of that step is resolving dependencies in both directions, upstream and downstream, so that a fix would not introduce a breaking change. The case study describes remediation as the point where Kai's ability to preempt attacks becomes concrete for engineers.